**What a tool's `description` does in the Claude API**

The `description` field of a Claude API tool definition is one of the inputs Claude uses to determine whether to call that tool; the user's request is the other. In Anthropic's calendar example, run on `claude-opus-5-6` with `tool_choice` of type `auto`, the `create_calendar_event` tool is described as "Create a calendar event with attendees and optional recurrence." The expected response to a request to schedule a 30-minute sync is a call to that tool.